A team on the Okta domain `acme.okta.com` that relies on Okta's built-in default authorization server ends up with the address `https://acme.okta.com/oauth2/default`. If the same team creates another custom authorization server, that server's ID takes the last position, giving `https://acme.okta.com/oauth2/<auth-server-id>`. Either address is the authorization server's issuer URL, the form that Workload Identity Federation with the Claude API uses for Okta.